**Comparison: looking up records, changing records and operating equipment**

Anthropic's November 12, 2026 announcement of its Claude for Manufacturing plugin described three tools with different reach.

| Tool | Who makes it | What it does |
|---|---|---|
| Infor connector in Claude for Manufacturing | Part of Anthropic's plugin | Looks up records, such as purchase orders and stock |
| Infor's own plugin | Infor, which was also releasing it | Lets teams make changes in Infor from Claude |
| Model Hardware Standard | Anthropic, which was developing it as a research preview | Gives programmable equipment a standard way to describe its measurements, settings and safety limits |

A buyer's work shows the first two rows. With Claude for Manufacturing, a buyer sourcing from another supplier can have Claude prepare the request for quotes and then compare the bids that come back. The Infor connector lets that buyer check purchase orders and stock before acting.

Changing a record in Infor is the job of Infor's plugin. Anthropic illustrates this with a steel shipment that slips by two weeks. The buyer asks Claude which customer orders are affected and how much steel other sites have. Once the buyer approves, Claude can release a purchase order to another supplier and reschedule the affected production in Infor. Claude's access follows the buyer's Infor permissions.

The third row marks a limit. Claude for Manufacturing does not operate equipment, and Anthropic said the Model Hardware Standard was what it was developing for that purpose.